**Q: Omnisend MCP is just for reading data, right? I assume I can't create anything through Claude.**

No, it creates things too. The Claude marketplace listing for Omnisend MCP names creation first among the things you can do directly from Claude: you can create campaigns, create automations and build segments. Exploring your Omnisend data is listed alongside those, as one capability among several. The tool list points the same way, since it includes omnisend_create, omnisend_update and omnisend_delete as well as omnisend_query and omnisend_search. For campaigns and automations, you review and edit the drafts and choose when to send or activate them.